**Request headers** is the field of a Claude API OpenTelemetry destination that lists the headers the API sends with each request to your OTLP endpoint. A typical entry is your observability platform's API key header. Put credentials only in header values. The Claude Console doesn't display those values again once you save the destination.